**5 business days, 15 days, 75% exhaustion**

Five business days from the start of leave is the first deadline when an employee's designation notice has not gone out yet. If medical certification has been requested but has not arrived, the deadline is instead 15 days from the date of the request. Once both have been sent and received, the next deadline falls at 75% exhaustion. These are the rules Claude follows under the log-leave skill of the employment-legal plugin, in Anthropic's claude-for-legal repository. The plugin treats what it produces as drafts that a lawyer reviews and verifies, not legal conclusions.